# Code review: time settings in a project's `.claude/settings.json`

A pull request proposes this Claude Code configuration, described as "24-hour Dublin time, with dates in the transcript viewer":

```json
{
  "timeFormat": "24h",
  "timeZone": "Dublin time"
}
```

**Comment on `timeFormat`.** The value `"24h"` isn't a preset; the preset is spelled `"24-hour"`. It also has no `%`, so Claude Code won't read it as a strftime pattern (a format string of `%` directives). Anything that is neither a preset nor a pattern counts as `"auto"`, so this line would change nothing.

**Comment on dates.** Since you want to control the layout, use a pattern. `"%H:%M"` would give `18:05`, but the transcript viewer uses the pattern as the complete timestamp, and that one has no date in it. `"%Y-%m-%d %H:%M"` produces `2026-09-01 18:05`. Note that the turn duration message will show the same longer form.

**Comment on `timeZone`.** This key expects an IANA time zone name, such as `"Europe/Dublin"` or `"UTC"`. With an unrecognized name, Claude Code uses each machine's system zone, just as it does when the key is absent. If anyone later switches `timeFormat` to `"24-hour-utc"`, times will stay in UTC and this key will be ignored.

**Comment on location.** A settings file is the right place for both keys. The `/config` menu lists only the time format presets and has no entry for `timeZone`. User, local or managed settings would accept them as well. Teammates need Claude Code v2.1.257 or later for either key.

Suggested revision:

```json
{
  "timeFormat": "%Y-%m-%d %H:%M",
  "timeZone": "Europe/Dublin"
}
```